`servers` and `proxy.url` are the two settings in `config/tunnel-client.yaml` to inspect when troubleshooting a Claude Enterprise MCP tunnel on Docker Compose. `servers` has to include the subdomain used in the connector URL. `proxy.url` has to be `http://mcp-proxy:8080`, and it is the setting to verify when the tunnel client's `doctor` diagnostic command fails its `local proxy` check.